**Q: Once the AI hands me a finished piece of work, my part is done, right? If it's wrong, that's on the tool.**

No, the result is still yours. Claude Academy's AI Fluency for Small Businesses course calls this stage Diligence, the second half of the Delegation-Diligence loop, which begins with deciding what to hand off. Diligence asks two questions: did AI get this right, and am I owning the result?

In practice it has three parts. You verify the output against what you already know. You are transparent about the role AI played, including with your customers. And you stand behind the output. If an AI summary of your sales report contradicts a pattern you noticed yourself, you check it before relying on it.